**zod peer dependency of the SDK**

The zod peer dependency of the SDK had its minimum version changed to `^4.0.0` in the Claude Code release notes. The same change, labeled [SDK], was listed twice: under Claude Code 2.1.0 (January 7, 2026) and again under 2.1.2 (January 9, 2026). Both entries gave the identical minimum.

```
^4.0.0
```